**We already use Claude on contracts. Does it help with case law research as well, or is it limited to agreements?**

Claude is useful for legal research beyond agreements. It can quickly analyze large volumes of case law, statutes, and legal commentary. From that material it can identify relevant precedents, draw out the key legal principles, and summarize complex legal arguments.

The practical effect is a significantly faster research process, which leaves legal professionals free to concentrate on higher-level analysis and on developing strategy. Wanting to streamline and expedite legal research is one of the key signs that an LLM such as Claude fits your work, alongside needs like high-volume document review.